Claude Code, when run in a GitLab pipeline through the beta GitLab CI/CD integration, can do five kinds of work. It creates and updates merge requests (MRs) from issue descriptions or comments. It analyzes performance regressions and proposes optimizations. It implements features directly in a branch and then opens an MR. It fixes bugs and regressions identified by tests or comments. It also responds to follow-up comments to iterate on requested changes.